# What intent.md Is in the AI-Native SDLC

Anthropic's AI-native SDLC playbook, a Claude Academy course, opens the software development lifecycle (SDLC) with one artifact, a file named `intent.md`. The file is a proto-spec written in Markdown. It states what is wanted, why it is wanted, and under which constraints, in the terms of the originator, meaning the person who raised the idea. It is human readable, it lives under version control, and the next stage can consume it immediately.

An intent can arrive by more than one route. A person may have an idea, a ticket may be filed, or an alert may surface an incident. The same rule applies on every route: whether a person or an event trigger started it, the product owner reviews and corrects the agent-written `intent.md` before it is committed.

The traditional SDLC handles an idea differently. Before anyone can act, the idea passes through backlog entries, user stories, story points and refinement meetings. Ownership changes at every handoff, so engineering receives something several steps removed from what the originator meant. The originator also has to convince a member of the product team to write the idea up, either with them or on their behalf. In the AI-native version, the originator brainstorms with Claude and produces the proto-spec directly, and processes that repeat are encoded as skills.

The playbook expects this change to appear as elapsed time. Its leading indicator for the step is the time from the first conversation to a committed `intent.md`, read from the Git history of the intent home, the shared place where these files are kept. That time is expected to drop from a multi-week cycle of elicitation and refinement to hours.